Two similar-looking strings sit in Hannah's notes, one beginning with `capp_` and one with `btgt_`. She administers tools for a university lab and can't remember which belongs in the first blank of the URL she is assembling.

She is calling Get Bundle Target, the beta Claude Tag endpoint of the Claude API that fetches one Bundle Target, which is a single attachment of a Bundle to a Slack channel or workspace:

```
GET /v1/organizations/claude_tag/bundles/{bundle_id}/targets/{target_id}
```

The prefix settles it. The `bundle_id` path parameter is a string holding the Bundle's identifier, and Bundle identifiers start with `capp_`. That value goes right after `/bundles/`. The `btgt_` string is the Bundle Target's identifier and goes at the end, as `target_id`.